OpenSSF Scorecard is a tool that automatically scores every dependency on signals such as branch protection, fuzzing coverage, signed releases and maintainer activity. It runs in CI and helps identify unmaintained packages. Anthropic's "Zero Trust for AI Agents" guide recommends wiring it in alongside an AI Bill of Material (AI-BOM), the record that tracks model provenance, training dataset lineage and fine-tuning parameters, so that model components and code dependencies carry the same risk signals.